**In Zoom Rivet, where do event handlers go, and how do I call the Zoom API?**

According to the `rivet-sdk` skill in the partner-built Zoom plugin for Claude, these are steps three and four of the common Zoom Rivet lifecycle, coming after you instantiate your client or clients. Event handlers are registered with `webEventConsumer.event(...)` or with shortcuts. Calls to the Zoom API are implemented through `client.endpoints.*`. The two shapes as the skill writes them are:

```
webEventConsumer.event(...)
client.endpoints.*
```

The first handles incoming events, and the second is the route for outgoing API requests.